**Q: I found an "Acme Insurance" claims manual in Anthropic's cookbook repo. It lists a $78/hr body labor cap for California. Is that an actual regulation?**

No. The file `cost_optimization/assets/policy_manual.md` in the anthropics/claude-cookbooks GitHub repository is sample data. It is an invented internal auto claims adjudication manual for a company called "Acme Insurance", and the $78/hr cap for Region 1 (CA, NY, MA, WA, NJ) belongs to that fiction. The same goes for its form numbers, such as CLM-204 and CLM-POL-9, its dollar thresholds, such as the $10,000 trigger for a sworn Proof of Loss, and its depreciation rates, such as 20% per year of age for batteries. All of these figures are illustrative, and none should be read as a real insurance rule.